An executive director has a board call in an hour and a spreadsheet open with four copied tabs, each with slightly different numbers. She keeps flipping between them, trying to work out which version of next year does the most damage.

A chat in the Claude app is the quicker route. She types her budget split in a sentence, adds the thing that might change, and asks for the scenarios side by side. Claude draws stacked bar charts next to each other, one per scenario, with a toggle at the top that switches between dollar amounts and percentages. Instead of cloning a tab, adjusting figures and comparing, she sees at a glance which future hurts most. The result is a comparison of shapes rather than a budget, which suits the short time she has before the call.